Halfway through a Claude Managed Agents session, an operator may want the agent to follow a new rule, for example to summarize its progress after each step. Editing the agent's `system` field is not an option, as that field cannot change while a session is under way. What works is an event that delivers the rule as a system instruction, effective for the current turn and all turns after it. That event is named `system.message`.